"Progress update" is the async tools name for a result that is both late and running. Late means that the `tool_result` block comes after the call's first answer, and running means that it has `status: "running"`, so the call stays open. An update for call `toolu_01` on the Messages API can look like this:

```json
{ "type": "tool_result", "tool_use_id": "toolu_01", "content": "Job 12: half of the tests are done.", "status": "running" }
```

The call still needs a final result, one without that status, once the work ends. Async tools require Claude Opus 4.8 or a newer model.